**Moving from desktop control to a browser keeps the same risks**

A team that narrows its Claude agent from a full desktop to webpages still has to plan for slow steps, imperfect reading of images, and injected instructions in content. Latency, vision accuracy and prompt injection are general agent limitations listed for the computer use tool, and they apply equally once the agent works inside a browser. The Claude API's browser use tool, declared as `browser_toolset_20260801`, inherits them.